A developer who is calling the Claude API without an SDK, or who is tracking down a bug in what their code transmits, should look at the JSON bodies themselves. For tool use, that means reading both requests and both responses of the Messages API tool loop, the exchange in which Claude asks for a tool and then gets the result.